A team edits its code so that a `cache_control` breakpoint changes from the default lifetime to `"ttl": "1h"`, and the next Claude API request reads an entry written moments earlier with the 5-minute setting. The read gives that entry another 5 minutes, despite the 1-hour value on the reading request. The rule in Claude prompt caching is that reading an entry cached with a 5-minute TTL (time to live) restarts its 5-minute lifetime.